Nearly every answer gets a 6. That is what Hana, a QA analyst, sees after asking an AI model to rate her Claude on Amazon Bedrock outputs with a prompt that requests only a number from 1 to 10.

Her setup is a model grader, meaning another AI model assesses the output, and the prompt is missing context. Claude Academy's Claude with Amazon Bedrock course makes the general observation that models tend to default to middling scores around 6 when the grading prompt doesn't ask for strengths, weaknesses and reasoning alongside the score. The course's evaluation prompt requests all four:

```text
Provide your evaluation as a structured JSON object with:
- "strengths": An array of 1-3 key strengths
- "weaknesses": An array of 1-3 key areas for improvement
- "reasoning": A concise explanation of your assessment
- "score": A number between 1-10
```

Hana replaces her number-only request with these fields.